A business development manager has a first call on Thursday with a small company that her team has barely dealt with. She worries that an AI-written briefing will pad the gaps with plausible guesses that she might repeat aloud.

The weekly-prep-brief skill in the Common Room plugin has a rule for sparse data. When Common Room returns little for a meeting's account or attendees, Claude is told to mark that meeting "Limited Data". It shows only what was returned plus any web findings, and it says what is missing so that the rep can check before the call.

The instruction is direct: "Don't fill the template; every fact must come from a tool call." Her Thursday entry may be shorter than the others, and its list of missing items tells her what to look up herself.